When Claude declines to work with a Word document or leaves an attached file un-uploaded, the cause may be a Microsoft Purview sensitivity label that the organization has blocked. A document whose label Claude is unable to read gets the same treatment and is not worked on. These outcomes occur in Claude for Word once an organization turns on blocking by sensitivity label, an option available on Enterprise plans.